Current Claude Desktop will not run a path that starts with `\??\` or `/??/`, according to the Claude Code 2.1.281 changelog. That release made a matching change on the gateway side: if the `envHelper` path of a `managedMcpServers` entry uses one of those two prefixes, startup is refused. The component that now enforces this rule is the Claude apps gateway.